A bike-touring planner describes the start and the end of each route with the same fields. The developer avoided copy-paste by pointing both at a shared schema file hosted on the company's server, and the Claude API answers with a 400 error.

Structured outputs, which make Claude follow a JSON Schema, reject an external `$ref` such as `'$ref': 'http://...'`. Local reuse works, because `$ref`, `$defs`, and `definitions` are supported:

```json
{
  "type": "object",
  "properties": {
    "start": { "$ref": "#/$defs/stop" },
    "end": { "$ref": "#/$defs/stop" }
  },
  "required": ["start", "end"],
  "additionalProperties": false,
  "$defs": {
    "stop": {
      "type": "object",
      "properties": {
        "town": { "type": "string" },
        "has_water": { "type": "boolean", "default": false }
      },
      "required": ["town", "has_water"],
      "additionalProperties": false
    }
  }
}
```

All basic types are available (object, array, string, integer, number, boolean, null), along with `required` and `default` for every supported type. A recursive schema that uses `$defs` or `definitions` returns a 400 error too. Some rules differ on Claude 5.5 and earlier models.